Code Review, a Claude Code feature, flagged a one-line change to a production service as critical in an internal case that Anthropic described in March 2026. The change looked routine and was the kind of diff that normally gets a quick approval, but it would have broken authentication for the service. It was fixed before merge, and the engineer said afterwards that they wouldn't have caught it on their own.